At a small auction house, remote bidders join through a web page. When a bidder switches on a camera partway through, nothing shows up for the auctioneer. Kofi, the freelancer who built the page, is looking for the missing piece.

With the Zoom Video SDK for Web, the app renders other people's video in response to `peer-video-state-change`, which fires when a remote participant's video state changes. The Zoom plugin's event-handling guide marks it critical. The payload is `{ action, userId }`:

```javascript
client.on('peer-video-state-change', async (payload) => {
  const { action, userId } = payload;

  if (action === 'Start') {
    const element = await stream.attachVideo(userId, VideoQuality.Video_360P);
    document.getElementById(`video-${userId}`)?.appendChild(element);
  } else if (action === 'Stop') {
    await stream.detachVideo(userId);
    const container = document.getElementById(`video-${userId}`);
    if (container) container.innerHTML = '';
  }
});
```

On 'Start', `attachVideo` returns an element that Kofi appends to the DOM, in that bidder's container. On 'Stop', he detaches the video and empties the container.